**Q: With thinking on, is the answer from `claude-opus-5-6` always the second block in `content`?**

A: No, so don't hard-code an index. A Claude Messages API response from `claude-opus-5-6` can hold a `thinking` block followed by a `text` block, but on a simple question Claude might skip thinking and return the `text` block alone. Select the block by its `type`, strip whitespace, and confirm that the result is a value you expect. For a multiple-choice reply in Python, where `message` is the response:

```python
answer = next(
    (block.text.strip() for block in message.content if block.type == "text"), None
)
if answer not in ("A", "B", "C"):
    raise ValueError(f"Unexpected answer: {answer}")
```

The `None` default covers a response with no `text` block at all, which then fails the same check.